Priya, a translator, uses the Claude app through most of her working day and closes her laptop lid each evening. One afternoon, after a coffee break, she saw a notice that the app was about to restart, and she asked IT to turn such restarts off.

This is Claude Desktop's update enforcement, and it is always on. If a downloaded update still isn't installed 72 hours after the download, the app restarts itself, by default after waiting for 10 minutes of user inactivity. A notification appears one minute before that restart.

The 72 hours count only while Claude Desktop is open and the computer is awake, so on Priya's laptop they stretch over more than three calendar days. The enforced restart also waits while Claude is working on a task or the update server gives no answer.